`session_id` and `thread_id` are the two path parameters of Get Session Thread (Amazon Bedrock), a beta Managed Agents endpoint of the Claude API. Both are strings. `session_id` is the unique identifier of the session that the thread belongs to, and `thread_id` is the unique identifier of the thread to retrieve. They fill the two placeholders in the route:

```
GET /anthropic/v1/sessions/{session_id}/threads/{thread_id}
```